**Why bother with a separate `BUG(port)` marker? If the port already copies the original's bugs, isn't the job done?**

The run1-toml difference report in Anthropic's code-migration-kit-with-claude-code repository argued that it was not, and gave two reasons from its comparison of two TypeScript ports of toml 0.10.2's encoder. First, the author of Translation B, the scratch baseline, had to guess the policy on bugs in the original. Second, Translation A, the rulebook-driven port, did reproduce bugs, but it left no machine-findable record that they were bugs. The report's proposed marker, `BUG(port): <repro>`, was meant to be greppable in the same way as TODO and PERF, so that sites copying malformed output or a crash could be found by search. Under the proposal, fixes would ship only in a flagged post-parity patch.